Mei's support bot throws away a conversation and opens a fresh one whenever the agent hits a cap on tool use or on repeated context summarization. She runs Claude Managed Agents on Amazon Bedrock (beta API), and the rebuild is unnecessary.

After a `session.error` holding `BetaManagedAgentsToolUseLimitReachedErrorObject` or `BetaManagedAgentsCompactionLimitReachedErrorObject`, the thread goes idle with `stop_reason: retries_exhausted`, and the next `user.message` begins a new turn. A child thread differs: it terminates after going idle this way.

Her handler needs two exceptions. With `async_tools` enabled on the session, the thread may remain `running` for a while first. And when a tool call is still waiting on the client, the thread can instead go idle with `requires_action` and not terminate. Mei therefore reads the thread's actual status and stop reason after the error before choosing what to send.